**`startMeeting` failures (Zoom Meeting SDK, React Native)**

`startMeeting` has its own entry in the React Native troubleshooting guide for the Zoom Meeting SDK, part of the Zoom plugin in Anthropic's knowledge-work-plugins repository. The guide gives two checks when the call fails. First, verify that `zoomAccessToken`, the token also called the ZAK, is present and unexpired. Second, ensure that the host account and the meeting's ownership match the ZAK context.